**I want to tweak two lines in a long workflow script and run it again. Does the whole script have to be sent a second time?**

No. With the TypeScript Agent SDK, the output of the `Workflow` tool (type `WorkflowOutput`) can include `scriptPath`, which points to the saved copy of the workflow script for that run. Open the file at that path, make your two changes, and pass the path back as `scriptPath` on the next `Workflow` invocation. The workflow reruns from the file, with no need to resend the script text. The field is optional in the type, so confirm that it's present. After the rerun, look at `error` too: if your edit breaks the syntax check, the status still reads `"async_launched"` but the run doesn't start.